# Troubleshooting file access in Claude Desktop on Claude for Government

These entries concern the sandbox, the local virtual machine where Claude Desktop runs shell commands and model-written code for Cowork and for file analysis in Chat.

**A folder can't be selected in the workspace picker.**
An administrator may have set **Allowed workspace folders** on the Config page. With that restriction in place, the desktop client refuses any folder outside the list in three places: the workspace picker, requests Claude makes during a session, and Claude's file tools. In Cowork, the file tools may read and write in folders that are on the list. Pick a listed folder, or ask the administrator about the list.

**A shell command can't reach a file elsewhere on the device.**
This is expected. Sandbox commands work on attached folders, a scratch area, and read-only reference material such as skill and plugin directories. The rest of the user's files are out of their reach.

**Claude changed files in the real folder, not in a copy.**
Attaching a local folder to a Cowork session mounts the whole folder into that session's sandbox. Changes are written directly to the folder on disk.

**A sandbox command can't modify a file attached on its own.**
Individually attached files are copied or hard-linked into an uploads directory for that conversation and mounted read-only.

**The conversation shows edits made to the original file after it was attached.**
Where the filesystem uses a hard link instead of a copy, edits to the original made while the conversation is open can be visible to the conversation.